Managed MCP is the control for local MCP servers that Claude Code uses. It is separate from Bash sandboxing, the feature in which the operating system limits where Claude's shell commands can write and which websites and servers they can reach. Local MCP servers run outside the file, host, and credential limits of an organization's Bash sandboxing policy, so an administrator who requires sandboxing through managed settings plans for those servers with managed MCP.